"Overkill" is the second question in the Presentation Pass Prompt of Anthropic's math-olympiad skill, a prompt for rewriting a proof that has already been verified. It asks whether any bound is stronger than needed, or any construction more general than the problem requires. Its rule is: "Match the strength of each tool to the strength of what it's proving." Where both a double exponential and a linear function work, the linear one should be used, since otherwise "the reader will wonder what the double exponential is hiding."